A member who upgrades a classic project from claude.ai chat or Cowork to the thread-based Claude Code Projects (public beta) ends up with two projects rather than one converted project. The original is archived. Its instructions, files, and memory are copied into a new project. To learn whether anything was left out of that copy, read the new project's `UPGRADE-NOTES.md` file.